Halfway through reworking a data-cleaning script, Priya, a graduate student in ecology, typed `/clear` in Claude Code and then realized she still needed the earlier discussion about missing sensor readings. She assumed it was gone.

The conversation is still there. Claude Code saves sessions, which are conversations tied to a project directory, continuously to local transcript files as you work. A session remains available after you exit and after you run `/clear`.

From inside her active session, Priya can type `/resume` to switch to a different session, including the one she just cleared. Had she quit Claude Code entirely, she could open the session picker from her shell and select the conversation there:

```bash
claude --resume
```